**Can I give custom `instructions` to threshold compaction on a message thread, and does the platform matter?**

Custom `instructions` are rejected, and yes, the platform matters. Message threads (beta) accept a single form of compaction at a token threshold: the `compact_20260112` edit with no `instructions` and with `pause_after_compaction` set to `true`. Set that field yourself, because its default is `false`. Every other form returns a 400 error on a request that includes `thread`.

The supported form is available on the Claude API, Claude Platform on AWS, and Claude in Microsoft Foundry. Claude Models on Google Cloud (Anthropic managed) offers message threads, but it is not among the platforms for this compaction form.